For a chain of laundromats, a developer is writing unit tests around a tool that clears Claude's data from closed-location Slack channels. She needs a realistic mock of the success reply, plus a mock of what a later lookup gets.

The tool calls Remove Slack Channel in the Claude Tag API, which is in beta for Claude Enterprise organizations only. A confirmed removal returns JSON with three fields:

```json
{
  "type": "slack_channel_deleted",
  "slack_channel_id": "slch_011CZkZmRt4vNq8sHbYw2KdX",
  "id": "slch_011CZkZmRt4vNq8sHbYw2KdX"
}
```

Her test can assert that `type` is `slack_channel_deleted` and that `slack_channel_id` is the `slch_` ID she sent. The second mock should return `404`, since requests with the removed channel's ID get that status from then on. Mocks are worth the effort here because a real removal can't be undone.